**When Claude Desktop refuses every Console organization, or none**

If Claude Desktop 5.11492.0 or later rejects every Claude Console organization at sign-in, check whether the list of allowed IDs in `forceLoginOrgUUID` is the empty array `[]` or can't be read. Either state shuts out all Console organizations while enforcement is on. The opposite result, no limit at all, comes from leaving `forceLoginOrgUUID` unset or blank. The key that switches enforcement on is `enforceConsoleSignInOrgList`, and an unreadable value there counts as `true`.